For archiving a journey, cancelling a message or checking a device in a Pushwoosh project, an AI client can be given tools named `archive_journey`, `archive_journey_v2`, `cancel_message` and `check_device`. A further tool, `compile_filter`, appears in the same list. All five belong to a plugin in the Claude marketplace called Pushwoosh ManyMoney.